**What procedure-coding leaves out**

The `procedure-coding` skill in Anthropic's Claude for Healthcare plugin excludes four things from its scope: modifiers, NCCI (National Correct Coding Initiative) bundling edits, MUE (Medically Unlikely Edit) units, and payer-specific code substitutions. Its README explains that these depend on payer rules not present in the clinical documentation. The skill assigns CPT and HCPCS Level II codes from encounter documentation, which does not contain those rules.